The cloud provider can be the reason an External Storage request fails in the Claude API. External Storage is a beta resource for a bucket that an organization registers from its own cloud account. If a request can't use it on the provider involved, the response has HTTP status 400 and a message that gives the reason. The error code for this refusal is `provider_not_allowed`:

```
error_code: "provider_not_allowed"
```